Comparable company selection is the first step of trading comparables analysis (valuing a company against similar public companies) in the valuation reference of the initiating-coverage skill, part of Anthropic's equity-research plugin in the anthropics/financial-services repository. Sharing an industry or sector is the primary criterion. The reference also looks for a similar business model and revenue streams, comparable size by market cap and revenue, a similar growth profile and margins, and similar end markets and geographies. A typical universe begins with 8-15 companies, drops those with unique circumstances, and finishes with 5-10.